After a shared document was changed during a Claude Cowork session, an operations director named Femi asks two questions: did the employee agree to that action, and roughly what did the session cost? The employee can't remember clicking anything.

Both answers are in the events from OpenTelemetry monitoring for Claude Cowork, a Team and Enterprise feature that streams activity to an organization's collector once an admin sets an OTLP endpoint (the collector URL) in **Organization settings > Cowork**. For each tool action, the events show one of three outcomes: the user approved it, the user rejected it, or it was initiated automatically under existing permissions. For each API request, they list the model, token counts, estimated cost, duration, and any errors returned. Femi should read the cost figure as an estimate.